**Does the Plintify plugin for Claude come with a connector, or is it skills only? I think it has both.**

It has both. The Plintify plugin, listed in the Claude marketplace for Italian construction documentation, includes a connector, itself named Plintify, that connects to app.plintify.com. Its skills include `capitolato` (tender specifications), `chiusura-cantiere` (site closure), `computo` (bill of quantities), `cronoprogramma` (works schedule), `dati-dello-studio` (reading a firm's data) and `nuovi-prezzi` (new prices during the works). The marketplace page shows the connector and these skills together under "What's included".